**How do I fully halt an agent that other agents delegate to? Self-hosted Claude Managed Agents, and I've already paused the agent itself.**

Pause its coordinators too. A coordinator is an agent that uses yours as a subagent, and pausing the subagent doesn't pause the coordinator's session. That session's sandbox can keep its access, and the subagent's calls can start or finish even at `paused`.

To find them, look for sessions that have your agent in `agent.multiagent` (`Agent.Multiagent` in the C# and Go SDKs), and pause each coordinator that owns one. Listing the paused agent's sessions won't help, because that list omits the sessions of coordinators that use it as a subagent.